**Billing dashboard for workflow runs: is the printout a required input?**

*Finance wants the cost and outcome of each run of our Claude Managed Agents (beta) agent, which uses dynamic workflows. I assumed I'd have to pull the workflow it wrote every time.*

You can leave it out. Following a run, reporting its result and reporting its cost all work without the workflow, which is the plan the agent writes when it starts a run. The session's event stream marks each run's start with `workflow_run.created` and its end with `workflow_run.status_ended`, where `result.type` gives the outcome. Fetching the workflow would add a paid turn for every run. Save that turn for cases such as improving a past run's quality, cost or speed, or investigating results that vary between runs.